Everything works at a translation agency: two clusters serve the glossary MCP server through one Claude Enterprise MCP tunnel, and translators reach it from claude.ai. Then the developer schedules a swap of the authority that issues the server certificates and realizes the new one has nowhere to go.

The arithmetic explains it. Both clusters were installed with a setup token, and each install of the tunnel stack that has a setup token adds a certificate authority (CA). One plus one makes two, which is the most that a tunnel holds. The limit is reached with only two installs, and no room is left for a CA replacement.

The best practice that avoids this state is to share your own CA between the clusters instead of letting each install add one. To see which installs use which CA, print the CA fingerprint of each install, including stopped ones.